"How many of these IDs do we have to collect?" The question comes from a developer at a landscape-design consultancy, where staff use Claude through a Claude Enterprise organization. The developer has started a spreadsheet with a row per department for filling in the AWS KMS key policy.

One row is enough. A Claude Enterprise organization has a single compartment ID, the identifier that goes into the `kms:EncryptionContext:anthropic:compartment_uuid` list in the policy's `AllowAnthropicCMEKCrypto` statement.

To copy it, go to claude.ai, open **Organization settings**, and choose the **Data and privacy** page (https://claude.ai/admin-settings/data-privacy-controls). In the **Encryption keys** section, find your key and copy the compartment ID from it. That value replaces `<COMPARTMENT_UUID>`, while the Anthropic organization ID replaces `<ORGANIZATION_UUID>` in the same statement. Per-workspace compartment IDs are found elsewhere, on the Claude Console's Data retention page.